A new hire at an insurance software company asks Claude Code to work as hard as possible on a tricky migration, then notices that his choice was replaced with another one. Nothing is broken on his machine. An organization can limit the effort level, the setting for the effort a model applies, for a given model in Claude Code. When that limit overrides a user's choice, Claude Code explains it:

```
Your organization limits effort for <model>, so Claude Code is using '<level>' instead of '<level>'
```

The first `<level>` is the one in use, and the second is the one it replaced. The message also names the model that the limit covers. A second message, `API Error: 400 Invalid effort level`, falls under organization effort limits as well, so the organization's limit is the thing to check in both cases.